**`is_error` next to `status`: not allowed (Claude Messages API)**

`is_error` is a field of the `tool_result` block, and `is_error: true` marks a tool call that ended with an error. It cannot share a block with `status`, the field that async tools use to report `running`, `completed` or `failed`. The values make no difference, because `is_error: false` counts as having the field. This block breaks the rule:

```json
{ "type": "tool_result", "tool_use_id": "toolu_01", "status": "running", "is_error": false, "content": "Export still running. Job ID: exp_12." }
```

Removing `is_error` from it fixes the problem.